The `prefix_mismatch_behavior` setting has two values on Claude Fable 5.2, and they decide the outcome when thinking blocks fail the prefix check because earlier content changed. `"error"` is the default and suits production whenever a mismatch can only mean a bug in your code. `"drop_block"` removes the affected blocks and carries on without their reasoning, and it needs the `thinking-binding-controls-2026-08-01` beta header. Because dropping blocks can raise output tokens, keep `"drop_block"` only while the underlying edit is being fixed.